**When AWS, Google and Azure variables are locked in Claude Code**

Whether a person's plugin is refused a write to an AWS, Google or Azure variable depends on that cloud's provider switches: the pin applies only while one of them is on or unreadable, and it includes the home variables used to find that cloud's sign-in. A parallel condition governs the home variables that locate an Anthropic profile, which are locked only while `ANTHROPIC_BASE_URL` is set or unreadable. The built-in `sec-default` mod applies both rules, with the cloud names in `hooks/policy/cloud-variables.ts`.